Image uploads is a Claude in Chrome capability in which Claude uploads an image to a website for you. You give Claude the image and tell it where to upload it. The destination might be an expense report, a form attachment, or a picture upload. Claude in Chrome is the browser extension for Google Chrome that lets Claude read, click, and navigate websites, and it is available on paid plans.